Time savings from a chat stop when the scientist steps away, since each step needs their direction. Delegating an entire workflow, along with a way to judge whether its output deserves trust, is the alternative. Two concrete results come from practicing it: a tested skill covering part of the scientist's work and an agent that sends a weekly report on the field. AI Fluency for Scientists (beta) on Claude Academy covers this under "Learn to work agentically".